The subagent usage prompt from Anthropic is a two-sentence instruction for reducing excessive delegation by Claude, a tendency that is strong in Claude Opus 4.6. Its first sentence lists the conditions that justify subagents (specialized agents that receive delegated work), and its second lists the work Claude should do itself:

```text
Use subagents when tasks can run in parallel, require isolated context, or involve
independent workstreams that don't need to share state. For simple tasks, sequential
operations, single-file edits, or tasks where you need to maintain context across steps,
work directly rather than delegating.
```

Add it when you see more subagent use than the task calls for.